**Getting `IP validation failed: <ip> is not a private address` from the proxy in my Claude Platform MCP tunnel. Meaning? Fix?**

The hostname of your upstream MCP server resolved to an address outside the RFC1918 private ranges (`10.0.0.0/8`, `172.16.0.0/12`, `192.168.0.0/16`). By default, the proxy in an MCP tunnel (research preview) dials only those ranges, as protection against server-side request forgery (SSRF).

First decide whether the logged address is legitimate. If it is, add the narrowest CIDR that covers it to `upstream.allowed_ips` in `config/mcp-proxy.yaml`. Setting that list replaces the RFC1918 default, so also include the private ranges used by your other upstream MCP servers. Don't reach for `0.0.0.0/0` outside local testing, since it turns SSRF protection off completely.